Before approving unattended coding sessions for his team, an engineering manager asks what Claude Code blocks and permits out of the box. So far he has been guessing from the blocked actions his developers mention.

Claude Code can print the list. Auto mode replaces routine permission prompts with a classifier, and the rules built into Claude Code for it are shown by this shell command:

```bash
claude auto-mode defaults
```

The output covers four lists: `environment` for trusted infrastructure, `allow` for exceptions to soft blocks, `soft_deny` for destructive actions that user intent can clear, and `hard_deny` for actions blocked even when the user asks.

One caveat limits how far he can rely on it. While `/status` in auto mode shows `Auto mode server` as `Enabled`, the server's built-in rules can differ from this output, and no `claude auto-mode` subcommand prints them.